Timestamps in a genealogy app's archive are stored as seconds plus a sub-second integer, and the original text of each Anthropic access record is gone. To hash those records for Claude Platform's Access Transparency transparency log (beta), the developer must regenerate both timestamps exactly as the Activity Feed rendered them, since a leaf takes strings byte for byte.

Both use RFC 3339 UTC with a `Z` suffix, but their fractions differ. `created_at` has no fractional digits when its microseconds are zero and exactly six otherwise. `accessed_at` has zero, three, six or nine digits, the shortest form that preserves its nanoseconds exactly. These Python helpers return the text placed between the seconds and `Z`:

```python
def created_fraction(micros: int) -> str:
    return "" if micros == 0 else f".{micros:06d}"

def accessed_fraction(nanos: int) -> str:
    if nanos == 0:
        return ""
    digits = f"{nanos:09d}"
    if nanos % 1_000_000 == 0:
        return "." + digits[:3]
    if nanos % 1_000 == 0:
        return "." + digits[:6]
    return "." + digits
```